Owen, a product manager who codes on weekends, notices that his practice agent opens its briefing with material the CEO has already read, while the new document sits near the bottom. He has been cutting and pasting paragraphs into a better order.

He is doing the Chief of Staff breakout in Anthropic's agent-sdk-workshop repository, which suggests adding prioritization to the system prompt, the standing instructions kept in `config.py`. The example line is:

```text
When multiple docs are relevant, lead with the one the exec hasn't seen yet.
```

This tells the agent how to order its material when several of the mock documents apply, such as the board pre-read questions and the Q1 priorities draft. It serves the exercise's goal of a result the CEO can use with 90 seconds of reading. Owen adds the line and runs `./workshop breakout chief-of-staff` again.